Tobias sells an online guitar course and is stuck writing the offer. He suspects that viewers have already described their frustrations under YouTube lesson videos, and he would like to use their own wording.

The vidIQ plugin for Claude includes `vidiq-comment-insights` for this kind of work. The plugin's listing says it finds deidentified viewer phrases, questions, objections, and desired outcomes in YouTube comments. Deidentified means the findings are separated from who wrote them. Transcripts serve as creator context, supplying what the creator said alongside what viewers wrote.

The stated uses are audience research, hooks, titles, scripts, or offers. For his course offer, Tobias would look at the objections and the desired outcomes. For the video promoting it, the viewer phrases and questions can feed the hook, title and script.